The Shapes plugin in the Claude Marketplace, which connects Claude to live HR data through Shapes MCP, keeps the access rules that a user already has in Shapes. Its listing says: "Your existing Shapes permissions carry through to every conversation, so everyone only sees what they're already allowed to." By that account, what a person can see in a Claude conversation is limited by that person's Shapes permissions.